KoalaFix's `settle` tool is used to settle an item in a team's shared memory. It supports five actions: retiring a note, dismissing an item, undoing, resolving a disagreement, and erasing a note for good. The tool is one of ten in the KoalaFix connector, which is listed in the Claude marketplace and gives software teams one memory across their AI tools.